**C# on Bedrock: region is set in my AWS configuration file, so I'm done, right?**

Not with `Anthropic.Bedrock` 0.14.1, the version used for Claude on Amazon Bedrock's `bedrock-runtime` endpoint that predates API version `2026-10-21`:

```bash
dotnet add package Anthropic.Bedrock --version 0.14.1
```

This version can't use the region stored in the AWS configuration file. Supply it through the `AWS_REGION` environment variable wherever the application runs.

Check your package references too. If the same project also pulls in the `Anthropic` package, that package has to stay below version 13. The older versions matter for Claude models numbered 4.6 or lower, which don't support `2026-10-21` on Bedrock and can return a 400 error.